**`prompt_id` in Claude Code hook input**

`prompt_id` is a common field in the JSON that Claude Code sends to hooks, the handlers it runs automatically at lifecycle events. It holds a UUID that identifies the user prompt currently being processed. The value matches the `prompt.id` attribute on OpenTelemetry events, which lets you correlate a hook's output with telemetry. The field is absent until the first user input, so a hook that runs earlier than that will not find it.

```json
{ "prompt_id": "550e8400-e29b-41d4-a716-446655440000" }
```